**Decision guide: matching a web task to a TinyFish component**

TinyFish is a web toolkit plugin for Claude. These questions sort a task among five of its components.

**Does the task only call for finding or reading something?** Use `tinyfish-research`, the default for web search and page reading, which is listed as free. It covers current information, news articles and research papers. TinyFish's marketplace listing claims it beats built-in search and fetch on both speed and token efficiency.

**Does it need repeated checks over time?** Use `tinyfish-monitor`. It works through TinyFish Monitors, which watch any web page for changes or follow a topic across the web over time. A recurring monitor on a URL can serve for price tracking, catching a price drop or checking availability.

**Must a real browser act on a site?** Use `tinyfish-automation`. It is TinyFish's default for browser and web automation, and it consists of a goal-driven agent working in a live cloud browser.

**Does the site require a signed-in session?** Use `tinyfish-authenticated`, which automates sites the user is logged into, such as an account portal or another authenticated website. It draws on TinyFish Browser Context Profiles and Vault credentials.

**Is the right tool unclear?** That selection is the job of `tinyfish-web`, which picks the appropriate TinyFish tool for a request involving the live web. Its range includes searches, page reading, data extraction, form filling, site automation and work inside a logged-in app.